# Design note: one stable Skill list for a valuation service

**Scope.** A production Python service sends Claude Messages API requests with prompt caching. Each job pairs a custom valuation Agent Skill with Anthropic's Excel Skill, which follows the recommended pattern of combining domain logic with document generation.

**Two Skills, no extras.** PowerPoint is excluded because no job makes slides, and Skills that go unused cost performance.

**A single constant list.** Skills render into the system prompt in a fixed order, so the same list yields the same cacheable prefix and a changed list causes a miss. The list and its ordering are defined once.

**Pinned versions.** Tracking `"latest"` for the custom Skill would let a new version with a changed description invalidate the cached prefix. Its ID is copied from the create-version response or the List Skill Versions API, and stays quoted in JSON or YAML because it is always a string, even when it appears numeric. The Excel Skill is pinned to a date-format version.

**Errors.** A `BadRequestError` mentioning `"skill"` is handled as Skill-specific, and others propagate.

```python
import anthropic

client = anthropic.Anthropic()

CONTAINER = {
    "skills": [
        {"type": "anthropic", "skill_id": "xlsx", "version": "20251013"},
        {
            "type": "custom",
            "skill_id": "skill_01AbCdEfGhIjKlMnOpQrStUv",
            "version": "skver_01AbCdEfGhIjKlMnOpQrStUv",
        },
    ]
}

try:
    response = client.messages.create(
        model="claude-opus-5-6",
        max_tokens=4096,
        container=CONTAINER,
        messages=[{"role": "user", "content": "Build a DCF valuation model"}],
        tools=[{"type": "code_execution_20250825", "name": "code_execution"}],
    )
except anthropic.BadRequestError as e:
    if "skill" in str(e):
        print(f"Skill error: {e}")
    else:
        raise
```